**Glossary: terms in a Claude Enterprise MCP tunnel domain or ID correction**

**Setup component.** The part of an MCP tunnel install that records the tunnel domain and tunnel ID during its first run. It can't confirm that the domain it records is right, so a wrong domain is stored like a correct one.

**Correct tunnel.** The tunnel whose domain and ID the install should have. Its page in claude.ai is where the right values are read and where the install's credentials are looked up.

**Owner.** A person with the Owner or Primary Owner role. An Owner opens the tunnel's page from **Organization settings > Tunnels** in claude.ai, reads the correct domain and ID, hands out connect tokens and setup tokens, and looks for or adds the certificate authority.

**Connect token.** A credential that the install stores and that should be listed on the correct tunnel's page.

**Certificate authority (CA) fingerprint.** The value used to look for the install's CA on the correct tunnel's page, where the CA can be present, revoked or absent.

**Setup token.** A token that an Owner issues on a tunnel. An install whose CA was created by setup needs one from the correct tunnel when it gets new credentials.

Three of these terms define a shortcut. After the wrong value is edited, the install can go to deployment without new credentials when each of these statements is true:

1. The install's connect token is on the correct tunnel's page.
2. Its CA fingerprint is on that page and isn't revoked.
3. Setup has never passed with a setup token that belongs to a different tunnel.

One false statement rules out this shortcut. A separate one applies when only the domain was wrong, which also goes straight to deployment.